**A colleague's runbook for swapping out our legacy Claude workspace key reads: delete old, create new, deploy. Something feels off. What's the right sequence?**

The retirement is in the wrong place, because the workspace key should go only after its replacement is deployed. For a move to a personal or service account key, the order is:

1. **Pick the key type.** Use a personal key for a tool only you run and a service account key for a shared or unattended workload.
2. **Create the new key**, scoped to the old key's workspace unless several workspaces are needed. An organization admin creates a service account key.
3. **Deploy it** wherever the integration reads the old one.
4. **Retire the workspace key.** Disable it in the Claude Console, confirm requests still succeed, then delete it.

Deletion is permanent, so your colleague's first step can't be undone.